Checking a product's model string against a fixed list tells a developer whether customers can pay for that usage through their own Claude organizations. Seven Opus IDs qualify: `claude-opus-5-6`, `claude-opus-5-5`, `claude-opus-5`, `claude-opus-4-8`, `claude-opus-4-7`, `claude-opus-4-6`, and `claude-opus-4-5-20251101`. So do `claude-fable-5-2`, `claude-fable-5-1`, `claude-fable-5`, `claude-mythos-5-2`, `claude-mythos-5-1`, `claude-mythos-5`, and `claude-mythos-preview`. The remaining six are `claude-sonnet-5-6`, `claude-sonnet-5-5`, `claude-sonnet-5`, `claude-sonnet-4-6`, `claude-haiku-5-5`, and `claude-haiku-4-5-20251001`. These twenty IDs work with Linked billing, a Claude API beta.